Working with pasted images changed in two ways in Claude Code 2.1.83. For file operations, Claude gained the ability to refer to the path on disk of an image pasted from the clipboard. For pointing at an image by its position in a prompt, each paste began placing a marker at the cursor, the `[Image #N]` chip.